**Memory store endpoints outside of a session**

Memory store endpoints let your own code manage a Claude Managed Agents memory store directly, without going through the agent. A store is a collection of text documents, called memories, each addressed by a path. Typical uses are building review workflows, correcting bad memories, and seeding a store before any session runs. The feature is in beta. Code that sets headers explicitly uses `agent-memory-2026-07-22` on these calls (`managed-agents-2026-04-01` on Amazon Bedrock), and sending both together returns a `400` error.